**Previewing and publishing with the Softr connector**

The Softr connector, which gives Claude direct access to a workspace in the AI app builder Softr, lets Claude preview the result of what it has built. Claude can also publish that work live. Publishing live carries a condition: Claude does it when the user asks it to.